Before a classroom demonstration, a high school computing teacher wants a quick check of his microphone setup without launching the whole voice assistant. He has just changed his microphone permission settings after the script could not access the microphone.

The ElevenLabs <> Claude cookbook in the anthropics/claude-cookbooks repository supplies a one-line test for this in its troubleshooting guide:

```bash
python -c "import sounddevice as sd; print(sd.query_devices())"
```

The command imports `sounddevice` under the alias `sd`, calls `sd.query_devices()` and prints the result. This is the same package that the cookbook's script, `stream_voice_assistant_websocket.py`, uses for real-time microphone recording. The cookbook places the test right after its permission fixes for macOS, Windows and Linux, and gives this single command with no separate versions per operating system.